A new hire wants to try a risky change somewhere safe before it reaches the live system, and he goes looking for a test deployment of the team's agent.

The archived riv2025-long-horizon-coding-agent-demo repository doesn't have one. There is effectively one environment, `reinvent`, which is production, with no staging or dev tier. He can run the agent on his own machine:

```bash
make launch-local
```

That target follows a different code path and doesn't use AWS Bedrock AgentCore, the container runtime for the deployed agent, so a local run doesn't exercise that runtime. The environment name is controlled by the `ENVIRONMENT` variable in the Makefile. It sets the suffix of the CloudFormation stack name, as in `claude-code-reinvent`, and it affects secret paths in Secrets Manager.